An elevator-maintenance firm gives technicians a Claude troubleshooting assistant. Its developer is sizing three chart widgets and needs to know how many data points one usage request can return for each.

On `/v1/organizations/usage_report/messages`, the usage endpoint of the legacy Usage and Cost API for Claude Console organizations, usage is aggregated into buckets, which are fixed time intervals. The `bucket_width` query parameter selects the interval, and every interval carries its own limit:

| `bucket_width` | Default limit | Maximum limit |
| --- | --- | --- |
| `1m` | 60 buckets | 1,440 buckets |
| `1h` | 24 buckets | 168 buckets |
| `1d` | 7 buckets | 31 buckets |

At the maximum, that covers a day of minutes, a week of hours or 31 days. For larger datasets the endpoint paginates: while `has_more` is `true`, send the `next_page` value as `page`. Requests need Admin API credentials, and new integrations should use the beta Usage and Cost Analytics API.